**We run Claude Platform on AWS and I've been searching CloudTrail for Access Transparency events. Nothing. Is AWS unsupported? Same question for Google Cloud.**

You're searching the wrong log. Access Transparency, which records human access to your content by Anthropic personnel, does cover Claude Platform on AWS. Its events are generated in the Compliance API, and AWS CloudTrail doesn't carry them. Read the Compliance API Activity Feed for `anthropic_access` events.

Claude Models on Google Cloud (Anthropic managed) is covered too. Those events also live in the Compliance API, and you authenticate with Google Cloud credentials to read them. Check the offering's name carefully, since Amazon Bedrock and Claude Models on Google Cloud (Google managed) are not covered.